**Looking up IDs, technical terms and specific phrases**

Some questions sent to a RAG (retrieval-augmented generation) pipeline built with the Claude API hinge on a precise string: an ID such as "INC-2023-Q4-011", a technical term, or a specific phrase. Embedding-based semantic search might miss these exact matches. The method that Claude Academy identifies as especially well suited to such lookups is lexical search with BM25 (Best Match 25).